Now and then, a bike-share company's hourly sync of Cowork and Claude Code sessions gets a 503 for an entire page of results. The developer's handler logs the error and moves to the next time window, leaving a gap in the data.

One cause of that status lies in tags, the labels such as cost codes that users in eligible Claude Enterprise organizations set on local sessions. The Compliance API list, retrieve, and messages endpoints for local sessions all return a `tags` object. When the API can't read the tags of a single session, the whole request returns a 503 error, so the other sessions on that page don't arrive either.

Retry the same request with backoff, waiting longer between attempts, and advance the sync window only once the page has been read successfully.